"Show me the question and the action it led to on one row," a bakery chain's operations lead tells her developer. He logs every request that Anthropic sends to their review service and joins the rows on `request_id`. The join comes back empty.

The service is an AI security server for Inference hooks, a Claude Enterprise feature. It receives a prompt frame with the conversation transcript and then, when Claude produces tool calls, a tool call frame listing them. The tool call frame has its own `request_id`, so the two never match on that field. Both IDs are opaque, which means he shouldn't try to derive one from the other or read structure out of them.

The field to group on is `session_id`. Where it is set, it has the same value on the prompt frame and on the tool call frame. His report also needs to handle rows where it isn't set.